`onRawDataFrameReceived` is the `IZoomSDKRendererDelegate` callback that the Zoom Meeting SDK for Windows calls when a share frame arrives. Its argument is a `YUVRawDataI420*`. The frame's size comes from `GetStreamWidth()` and `GetStreamHeight()`, and its three image planes come back as `char*` buffers. The partner-built Zoom plugin's example reads them like this:

```cpp
unsigned int width = data->GetStreamWidth();
unsigned int height = data->GetStreamHeight();
char* yBuffer = data->GetYBuffer();
char* uBuffer = data->GetUBuffer();
char* vBuffer = data->GetVBuffer();
```